**Q: The Google Cloud URL for updating a Claude managed agent has `/v1/` in it twice, which looks like a typo to me. How is it put together, and do I still need a workspace header?**

It isn't a typo. On Google Cloud (Anthropic managed), the Update Agent URL (Claude Managed Agents, beta) has two parts after the host `claude.googleapis.com`:

```
/v1/projects/$ANTHROPIC_GOOGLE_CLOUD_PROJECT/locations/global/workspaces/$ANTHROPIC_GOOGLE_CLOUD_WORKSPACE_ID/invoke
/v1/agents/$AGENT_ID
```

The first part names your project, the location `global` and your workspace ID, and ends in `/invoke`. The second part is the ordinary Claude API path for the endpoint, appended directly after `/invoke` to form one continuous URL. The workspace is already in the path, and this request sends no `anthropic-workspace-id` header. That header is how the Claude Platform on AWS form names its workspace.